**Q: Checking my understanding of `/pre-meeting` in Claude for Financial Advisors: the estate platform's look-back report is only for tax returns, and Claude isn't supposed to estimate tax numbers on its own. Correct?**

Correct on both points. The `/pre-meeting` skill notes that the look-back report, which gives figures such as taxable income and federal and state tax, exists for filed tax returns only. There is never one for a trust, will or other estate document. On the numbers, the skill tells Claude to cite each figure to the estate platform (for example Wealth.com) and to its tax year, and never to recompute or estimate a figure that it wasn't given.